`xhigh` and `max` are the two highest effort levels on Claude Sonnet 5.5, where effort (`output_config.effort` in the Messages API) sets token spending. Use them only where evals show a quality gain. At these levels, keep adaptive thinking, the default thinking mode. Sending `thinking: {"type": "between_tools"}`, the type that skips up-front thinking, returns a 400 error with either one. This Python request leaves thinking at its default:

```python
client = anthropic.Anthropic()

response = client.messages.create(
    model="claude-sonnet-5-5",
    max_tokens=4096,
    messages=[{"role": "user", "content": "Plan a database schema migration."}],
    output_config={"effort": "xhigh"},
)
```